**Can Claude fetch context only when it's needed, so I'm not shipping everything on each call?** *We send a long product handbook plus dozens of tool schemas every time.*

Yes, with a separate Claude API lever for each.

The handbook can move behind a tool or a skill. Skip that if calls typically need most of the document instead of one part, or if your eval starts missing cases that turn on rules the model has to go looking for.

For the schemas, use tool search with `defer_loading`, which loads definitions on demand. Measure their size first: many or heavy schemas justify it, but under roughly 10K schema tokens the search step is overhead.